An IT administrator at a game studio, Gareth, keeps a wiki page asking developers to use only approved Claude Code add-on sources and to please install the studio's house bundle. Half the team never reads it.

Claude Code's managed settings let an organization enforce this instead of requesting it. The bundles are plugins, directories of skills, agents, hooks, or MCP servers installed as one unit, and the sources are marketplaces, catalogs that list plugins. Through managed settings the studio can:

- allowlist or block marketplaces,
- force-install plugins, and
- turn off session-only plugin loading.

Gareth can allowlist the marketplaces the studio approves and force-install the house plugin. A managed policy can even block Anthropic's official marketplace, which Claude Code otherwise adds the first time someone starts an interactive terminal session.